A scheduled deployment whose runs show no error can still fail to start sessions in self-hosted Claude Managed Agents, and two causes are worth checking. The first is availability: servers that were busy or down cause late and skipped runs. The second is configuration: schedules don't run on a server that uses your own authorization service. Look into both once you've confirmed that the runs report nothing wrong.